**Leading and lagging indicators for a policy skill**

A Claude Code policy skill is measured with two indicators. The leading indicator is the time from the policy owner approving a policy change to the updated skill merging, taken from the PR on the skill folder. The lagging indicator is PR review findings that cite the policy, which should fall toward zero. If they don't, either the skill isn't triggering or its text has drifted from the official policy.